A sports-statistics site marks a helper as dead whenever its stream shows an error, yet some of those helpers go on to finish their match summaries. The helpers are threads of a workflow run in Claude Managed Agents (beta), a program the agent wrote to run many agents, and each thread has its own event stream.

A thread's stream can get a `session.error` when one of its model requests is rate limited or the model is overloaded. The type is `model_rate_limited_error` or `model_overloaded_error`. The deciding field is `retry_status.type`. With `retrying`, the server is retrying the request and the thread is still working. With `exhausted`, the thread has failed. The site should mark these errors as failures only on `exhausted` and show `retrying` as still in progress.